Compare two strings when the token exchange fails during a Helm install of a Claude Platform MCP tunnel (research preview): the audience on your federation rule and the audience in the chart. Left untouched, the chart uses the scheme-less `api.anthropic.com`, which doesn't match a rule that says `https://api.anthropic.com`. Bring the chart into line with the rule by changing `api.wif.audience`.